**Q: After compacting I need to restate some system instructions and tool additions. Right after the summary block seems the logical spot. Correct?**

That spot is the one to avoid. With Claude API on-demand compaction (beta `compact-2026-09-04`), a system message between the `compaction` block and the kept turns (those appended since the compaction request) breaks the kept turns' thinking.

Re-declare the lost instructions or tool changes in a `role: "system"` message on the first request that adopts the block, directly after that request's new `user` turn. The order is:

1. The `compaction` block
2. The kept turns
3. The new `user` turn
4. The `role: "system"` message with the re-declarations

Leave that message in the same position on later requests.